**TinyFish: a web toolkit plugin for Claude**

TinyFish is a plugin in the Claude marketplace. Its listing calls it "The complete web toolkit for your agent" and names four abilities. The first is web search, which the listing says returns answers in milliseconds. The second is fetching: given any URL, TinyFish returns the content as clean markdown. The third is a browser agent that can be sent to navigate sites, fill forms and extract structured data. The fourth is a headless browser that can be started when full programmatic control is needed.

The plugin ships these abilities and their support tools as eight components. Two have plain names, `doctor` and `feedback`. The other six carry the product name as a prefix: `tinyfish-authenticated`, `tinyfish-automation`, `tinyfish-browser`, `tinyfish-monitor`, `tinyfish-research` and `tinyfish-web`.

Of the eight, `tinyfish-web` is the one that chooses among tools. When a request involves the live web, it picks the TinyFish tool that suits the task. Requests of that kind include searching, reading pages, extracting data, filling forms, automating a site and working in an app where the user is logged in.

Search and page reading belong to `tinyfish-research`, which the listing presents as the default and as free. It looks up current information, news articles or research papers. The listing also claims that it is faster than built-in search and fetch, and more token-efficient than them. That comparison is the listing's own statement about the product.